A live conversation with a Claude Managed Agents agent can happen entirely in a terminal through the `ant` CLI. With the agent's ID in `AGENT_ID` and the environment's ID in `ENVIRONMENT_ID`, start a session and capture its ID:

```bash
SESSION_ID=$(ant beta:sessions create --agent "$AGENT_ID" \
  --environment-id "$ENVIRONMENT_ID" --transform id --raw-output)
```

Quitting the chat later with Ctrl+C won't stop that session. The command that opens the chat view is `ant beta:sessions connect`, which takes the session ID:

```bash
ant beta:sessions connect "$SESSION_ID"
```